Sign-in order explains a limit of the Anthropic Terraform provider (beta). Authentication happens ahead of the plan, and the workspace follows from the credential, so a workspace created during an apply can't receive agents or other Managed Agents resources in that same apply. The work splits in two: one configuration creates the workspace, and another, run with a credential for that workspace, manages what goes inside. As a safeguard, the second configuration sets `workspace_id` in its provider block, which halts the provider when the credential acts elsewhere.